**Reducing context that does not come from tool results**

Tool output is only one thing that fills an agent's context window. Reasoning text written by the agent, exchanges with the user, and decisions accumulated across a session take up space too. A developer on the Claude API who needs to shrink all of this, tool results included, can have a model summarize the conversation and continue from that summary, accepting the inference cost of running the summarizer. The strategy with this reach over all context growth is compaction.